**Worked example: one project on two Claude plans**

Suppose two groups each need a presentation and a shared project plan. One group is on Claude's Team plan and the other is on Enterprise. Both want to use the beta templates that Anthropic announced on September 16, 2026.

The tools involved are the same for both groups. The presentation is a job for Claude Slides, which lets a person begin from a slide template instead of a blank page. The project plan suits Claude Docs, in which a person writes a document together with Claude and their team and keeps it up to date as it changes.

*The Team group.* The Design, Slides and Docs templates are on by default for Team, as they are for Pro, Max and Ultra. This group can start the deck from a slide template and draft the plan in Claude Docs with no enabling step.

*The Enterprise group.* On Enterprise, the three templates are off until an Owner turns each one on. This project calls for two of them, so an Owner has to enable both Slides and Docs. If the Owner switched on Slides alone, the group could build its presentation from a template, while the Docs template would remain off. The Design template, which this project does not need, would also stay off until an Owner enabled it.